Every translated menu item in a restaurant kiosk app gets a database row, and the developer wants that row to hold both Claude's reply and the `request-id` value from the HTTP headers, taken from a single call. The Anthropic Python SDK handles this with `.with_raw_response`, a property that gives access to the raw HTTP response. It exists on resources, such as `client.messages`, and on the client itself.

```python
from anthropic import Anthropic

client = Anthropic()

response = client.messages.with_raw_response.create(
    max_tokens=1024,
    messages=[{"role": "user", "content": "Hello, Claude"}],
    model="claude-opus-5-6",
)

request_id = response.headers.get("request-id")
message = response.parse()
print(request_id, message.content)
```

`response.headers.get("request-id")` supplies the header. `response.parse()` supplies the same object that `messages.create()` would have returned, so the code that already reads `message.content` for the translated text keeps working. One request fills both columns of the row.